Marisol runs a small tutoring company and has three projects in mind: tutors linking their own Zoom accounts to her booking site, a nightly job that runs with nobody logged in, and lessons embedded in her app. She wonders whether one kind of login covers all three.

The Zoom plugin for Claude, in `partner-built/zoom-plugin` of Anthropic's knowledge-work-plugins GitHub repository, has an authentication reference in its general skill. It says the method depends on the use case and lists three for Zoom APIs and SDKs:

- **OAuth 2.0** gives user-authorized access, on behalf of a user. It fits the tutors' linked accounts.
- **Server-to-Server OAuth** is for server-side automation with no user interaction. It fits the nightly job.
- **SDK JWT** is for Meeting SDK and Video SDK authentication. It fits the embedded lessons if she builds them on either SDK.